`` `compaction` cannot be used with a running or late `tool_result` `` is the 400 error that the Claude Messages API returns when a request sets the `compaction` parameter while `messages` contain a running result or a late result from async tools. That parameter belongs to compaction on demand. The restriction depends on what `messages` hold, so it still applies after every async call has ended. The fix is to send the request without `compaction`.